**Handoff memo: speeding up the weekly Claude translation job**

Dana, here is where the latency work stands as you take over.

**What is being timed.** The job translates product descriptions through the Claude API and has to finish before Monday's publishing run. A job with a finish time is judged on its total wall-clock time at production's concurrency, so please keep test runs at that setting. Don't borrow the method from the pricing service next door. That one is a machine caller with a deadline, which is judged on the whole call at a high percentile against the deadline.

**Cost limit.** `/claude-api latency-optimize` offers three levels. "No extra cost", the default, keeps total cost per task at today's figure or lower. "Up to double today's cost" allows a total within twice that figure. "No cost limit" makes latency the priority regardless of per-task cost. Finance approved the middle level.

**Quality limit.** The localization team chose "Allow a quality drop", so faster changes with lower eval scores stay in the results. Each one is shown with its score and time next to the current setup's, and we pick which to apply. Nothing has been picked yet.

**If the deadline still can't be met.** The limits may leave too little room. In that case the report should state so plainly and set out what relaxing each limit would gain, using measurements where the testing budget stretched that far and labeling the rest as estimates. The workflow never loosens a limit by itself. Moving to "No cost limit" is our decision as the users, so take those numbers to finance first.